**Design note: a backend service that collects tool approvals**

*Scope.* The service gathers tool calls that wait for approval in Claude Managed Agents (beta) sessions, shows them to operators, and sends the answers back. Some of these sessions use async tools.

*Trigger.* The service queues a call when its tool-use event arrives with `evaluated_permission` (the outcome of the permission check) equal to `"ask"`. We rejected the idea of waiting for `session.status_idle` alone. With async tools, the agent's other work can go on while a call waits, so that idle event might never come, and the call is answered with the ID of its own tool-use event.

*Role of the idle event.* A session emits `session.status_idle` with `stop_reason.type` set to `requires_action` when a call is still pending and nothing else is left to do. The service compares its queue with `stop_reason.event_ids`, the list of calls still waiting on us. That list also contains custom tool calls that need a custom tool result, so the service confirms only the IDs whose outcome is `ask`.

*Ordering.* In async sessions, an allowed call can start while an earlier one still waits. The queue therefore does not assume that calls run in arrival order.

*Replies.* Each answer is a `user.tool_confirmation` carrying `tool_use_id`, a `result` of `"allow"` or `"deny"`, and a `deny_message` when the operator explains a refusal. Decisions that an operator makes together for one session travel in a single `events` request.

*Alerts.* The service subscribes to webhooks to get a notification when a session pauses for input.

*Compatibility.* Unrecognized values of `evaluation.type` or `reason_code` are stored and passed through without raising an error.